**We shipped on `computer_20251124`. Is the agent loop guidance only for new builds?** *We're moving to the toolset and I assumed it was beginner material.*

It applies to you too. Anthropic's guidance for implementing computer use holds for new integrations and for ones migrated from `computer_20251124`. Begin with the migration steps for that version, then follow the same implementation advice as everyone using `computer_toolset_20260801`.

The agent loop remains the core of computer use. It's the program that handles communication between Claude and the environment: Claude requests tool actions, your application runs them, and the results, such as screenshots and command outputs, are returned to Claude. With the toolset, one response can hold several `tool_use` blocks, and the loop has to answer every one.